The ticketing site of a small ferry operator is written in PHP, the onboard kiosks run Java, and a contractor just delivered a Go service for timetables. All three should let Claude call tools without anyone writing the request-and-reply loop by hand. Copying a method name from one codebase to another keeps failing.

The feature is the Claude SDK tool runner, which sits under the beta namespace and drives the tool loop. Each language spells it its own way:

- PHP: `$client->beta->messages->toolRunner()`
- Java: `client.beta().messages().toolRunner()`
- Go: `client.Beta.Messages.NewToolRunner()`
- C#: `client.Beta.Messages.ToolRunner()`
- TypeScript: `client.beta.messages.toolRunner()`

Go is the only one with a `New` prefix, and Java reaches the method through `beta()` and `messages()` calls. Python, for comparison, uses `client.beta.messages.tool_runner()`. In each case the tools are defined as functions and passed in as a list.